`expiresInSeconds(...)` is given a long value in the Anthropic Java SDK, written with the `L` suffix as in `86400L`. Added to a `FileUploadParams` builder, it turns a Claude Files API upload into a temporary file, in this case one that expires 86,400 seconds (24 hours) after the upload. Allowed values run from 3,600 to 7,776,000 and can't be changed later. File expiry is not a guaranteed-deletion control.

```java
FileMetadata temporary = client.files().upload(
    FileUploadParams.builder()
        .file(Paths.get("/path/to/doc.pdf"))
        .expiresInSeconds(86400L)
        .build());
System.out.println(temporary.id() + " " + temporary.expiresAt()); // an Optional
```